A physiotherapy chain wants two Claude tools: one summarizes treatment notes, and the other drafts equipment purchase orders. The developer hopes to run both in one organization with Anthropic's extra safeguards switched on.

The tools need different organizations. Enterprise Frontier Safeguards (EFS), in beta on Claude Models on Google Cloud (Anthropic managed), is not a HIPAA-eligible service, and a Business Associate Agreement (BAA) doesn't cover it. Protected health information (PHI) must never be sent to a workspace that uses EFS.

A second workspace wouldn't solve this, because the conflict also exists at organization level: an organization with HIPAA readiness turned on can't get EFS at all. Any workload with PHI, such as the note summarizer, goes in a separate organization with HIPAA readiness turned on. The purchase-order tool, kept free of PHI, can use an EFS workspace in the other organization.